**Pulling the ID out in Python**

Every afternoon Viktor, a data engineer, copies a helper agent's ID from his console output and pastes it into a second script. He wants his Python Claude Agent SDK code to pick it up unaided.

When a subagent (a separate agent instance invoked through the Agent tool) completes, the tool result contains the text `agentId: <id>`. Viktor can check each `ToolResultBlock` in a message's `content` and run a regular expression on its text parts. Because `block.content` may or may not be a list, the function normalizes it first:

```python
import re
from claude_agent_sdk import ToolResultBlock

def extract_agent_id(block: ToolResultBlock) -> str | None:
    parts = block.content if isinstance(block.content, list) else [{"text": block.content}]
    for part in parts:
        if match := re.search(r"agentId:\s*([\w-]+)", part.get("text") or ""):
            return match.group(1)
    return None
```

The built-in `Explore` and `Plan` agents can leave the ID out, in which case the function returns `None`.